**One quote, revised with a change record**

After a customer pushes back on a price, there should still be just one quote, updated where it stands and accompanied by a record of each change and its reason. CAD stays closed during the revision. The rule is stated in Claude for Manufacturing's `quote-build` skill as: "On a counter: revise in place with a change record. Never a second quote, never reopen CAD."